**Memory edits, session files and `/workspace`: data at risk**

Memory edits, session files and `/workspace` are each exposed when you manually stop a sandbox on self-hosted Claude Managed Agents:

- Memory edits that the worker hasn't uploaded are lost.
- An ended session's files can be deleted when its sandbox stops.
- `/workspace` can go with a Kubernetes pod that is `Terminating`.

Make the decision about copying the session's files before you stop anything. The sandbox's code runs for as long as the copy takes.